A clinic administrator is drafting a one-page cheat sheet for incoming students and wants to show exactly how to type the command that records and reviews client contacts.

In the legal-clinic plugin (Claude for Law School Clinics, in Anthropic's claude-for-legal repository), that command is `/client-comms-log`, and its arguments are:

```
[case-id] [--add (default) | --read | --summary | --patterns]
```

Two rules belong on the cheat sheet. First, the case ID is required, because every log belongs to one case; if a student leaves it out, the skill tells Claude to prompt for it. Second, the flag picks the mode, and with no flag the mode is `--add`, which logs a new entry. The other three flags show recent entries (`--read`), give a one-paragraph condensed read (`--summary`), or scan the log for concerns (`--patterns`).